**What ultrareview uploads**

Ultrareview (`/code-review ultra`), Claude Code's research preview cloud review, handles uploads differently by review type. For a branch review, Claude Code bundles the repository state and uploads it to a cloud sandbox. That upload follows the rules for uploading a local repository to a cloud session, which cover size limits, checkout requirements, and what happens to uncommitted changes in files named like credentials or keys, such as `.env` and `*.tfvars` files. For a pull request review, Claude Code uploads nothing from your machine.